**Our organization owns a few Plugins, and I'd like to control who gets each one from a script. Is there anything in the Claude API for that?**

Yes. The Claude API has beta Plugin Installation Settings endpoints for this. An installation setting says which members a Plugin is for, and the endpoints work on Plugins that the organization owns. They share one base path:

```
/v1/organizations/plugins/{plugin_id}/installation_settings
```

Three operations sit under it. One lists a Plugin's settings with `GET`, one sets or changes a setting with `POST`, and one removes a setting with `DELETE`. The set and remove calls add a `{target}` segment to the path, and they apply to the whole organization or to one RBAC Group.